Given a list of questions in TypeScript, each one becomes a batch entry for Claude by pairing a label with its request parameters. The label is any string the developer chooses, and it returns as `result.custom_id` on the result for that request. The `model`, `max_tokens` and `messages` values sit together in a second field. In the Message Batches API these two fields are `custom_id` and `params`.

```typescript
import Anthropic from "@anthropic-ai/sdk";

const client = new Anthropic();
const questions = ["What is a comet?", "What is a nebula?"];

await client.messages.batches.create({
  requests: questions.map((q, i) => ({
    custom_id: `question-${i + 1}`,
    params: {
      model: "claude-opus-5-6",
      max_tokens: 16000,
      messages: [{ role: "user" as const, content: q }],
    },
  })),
});
```